**Q: I've heard the Archera connector only gives portfolio-level totals and can't show a single commitment. True?**

That is mistaken. Besides checking portfolio health for each cloud, the Archera connector for Claude lets you inspect individual commitments across AWS, Azure and Google Cloud. According to Archera's listing in the Claude marketplace, you can see which commitments are active, which are expiring and which are underutilized. You can also look at a commitment's daily utilization and at the resources each one covers. A user could, for instance, ask Claude which commitments are underutilized and then ask what resources one of them covers.